**HTTP 401 and "couldn't connect"**

HTTP 401, or a connector showing "couldn't connect", is a symptom covered by the Claude Managed Agents TypeScript MCP server quickstart (anthropics/claude-quickstarts, `managed-agents/mcp-server-typescript`) for its HTTP transport, the one that claude.ai reaches over the network. The quickstart lists three causes to check: the URL is wrong, the server is not reachable, or the token doesn't match. The token is the bearer token that gates the server, and a wrong one is answered with a bare 401.